New documents keep arriving at a legal team, Claude keeps summarizing them, and some of those summaries may miss the mark. Each miss can join the training examples, refining the model a little more, until it has gradually become highly specialized for the team's summarization work. This is the "improve iteratively" stage of fine-tuning, which treats retraining on custom data as an ongoing feedback loop instead of a single run. Claude fine-tuning is currently an Amazon Bedrock-only option.